**Q: Do I need to quote `${CLAUDE_PROJECT_DIR}` in a Claude Code hook command?**

In shell form, yes: wrap each path placeholder in double quotes. That goes for `${CLAUDE_PROJECT_DIR}`, `${CLAUDE_PLUGIN_ROOT}`, and `${CLAUDE_PLUGIN_DATA}` alike. Here is a quoted placeholder in YAML frontmatter:

```yaml
- type: command
  command: '"${CLAUDE_PROJECT_DIR}"/scripts/security-check.sh'
```

The recommended choice, though, is exec form for any hook that references a path placeholder. This handler carries an `args` array and leaves the placeholder without extra quotes:

```json
{
  "type": "command",
  "command": "${CLAUDE_PROJECT_DIR}/.claude/hooks/check-style.sh",
  "args": []
}
```

So prefer exec form whenever a Claude Code hook uses a placeholder, and fall back to double quotes when you write the hook in shell form.